**Mistaken assumptions when planning Idira SWA federation**

Idira Secure Workload Access (SWA) gives a workload a SPIFFE ID and a JWT-SVID, a short-lived token carrying that ID. To accept the token through Workload Identity Federation, the Claude API needs a federation issuer, which says whose tokens to trust, and a federation rule, which says which IDs get access. The four beliefs below lead to faulty issuers or rules.

**"One issuer covers our whole organization."** That holds only with a single trust domain. Every SWA trust domain has an issuer URL and signing keys of its own, so three trust domains call for three federation issuers.

**"`discovery` mode works for any issuer."** It needs a public issuer. If Anthropic can't reach yours, give Anthropic the public keys through one of the other JWKS source modes.

**"A custom SPIFFE ID template has to be abandoned."** It can stay. Create the rule with the ID you expect the template to produce, then decode a JWT-SVID where the workload runs and confirm that its claims show that ID.

**"A trailing `*` matches only my workload's pods."** It matches on the prefix alone: each workload whose SPIFFE ID starts with the text before the `*` gets access. The character before the wildcard therefore matters.

| End of `subject_prefix` | Also matches `my-service-account-2`? |
| --- | --- |
| `sa/my-service-account/*` | No |
| `sa/my-service-account*` | Yes |

Keep the `/` in front of the `*`, and use a wildcard only when part of the ID changes.